**For the built-in spreadsheet skill in Claude Managed Agents I passed `"xlsx"` as `skill_id`. Do I just use my own skill's name the same way?**

No. A name such as `"xlsx"` works for Anthropic skills (`type` of `"anthropic"`). A custom skill uses its skill ID from the Skills API, such as `"skill_abc123"`, with `type` set to `"custom"`. Skills attach to the agent definition in `agents.create()`. In the Python SDK:

```python
agent = client.beta.agents.create(
    name="Financial Agent",
    model="claude-opus-5-6",
    skills=[
        {"type": "anthropic", "skill_id": "xlsx"},
        {"type": "custom", "skill_id": "skill_abc123", "version": "latest"},
    ],
)
```

The `version` field is optional for both kinds and defaults to `"latest"`.